**The bash tool is schema-less**

The Claude API bash tool, which lets Claude request shell commands for the developer's application to run, is schema-less. The developer doesn't provide an `input_schema`, the field that would otherwise describe a tool's inputs. The schema is built into Claude's model, for example `claude-opus-5-6`, and it can't be modified. The definition for the current version therefore contains just a type and a name:

```json
{"type": "bash_20250124", "name": "bash"}
```